Call order matters in a Zoom App: configuration has to come ahead of every other Zoom Apps SDK method. An app meets this rule by running `await zoomSdk.config({...})` first. If some other method runs earlier, the SDK answers with the error code `NOT_CONFIGURED`, one of five common codes that the Zoom plugin for Claude lists in its Zoom Apps SDK troubleshooting guide.